# Fixed, assigned, free and required: latitude in a hill-climbing round

A round of eval hill-climbing on a Claude-powered app goes analyze, apply, run, record. Its decisions carry very different amounts of discretion.

## Fixed
Two constraints are non-negotiable in every round. Transcripts outside the *train* split (the cases set aside for reading) are never opened. The eval set and the budget stay as they are unless the user is consulted.

## Assigned
The analyzer, a subagent that proposes the round's change, does not choose its own objective. It is told which metric the round targets, what is in scope and what is off-limits, and it is given the current version of the artifact being changed. In round 1, the target is the goal agreed beforehand plus the guardrail metrics that must hold. A team cutting latency while quality holds would state both.

## Free
How the analyzer reads is its own business. After scanning the train scores it may sort by the target metric, diff low scorers against high scorers, correlate across metrics, or look for cases that have stayed flat across rounds.

## Required under a condition
When time or an environment change separates the baseline from the round, the candidate is judged against a no-change control scored alongside it. If a stochastic build lies between the lever being changed and the score, the control has to repeat that build, not merely the scoring. The re-run also estimates, at no extra cost, the same-environment flip rate. That rate is a noise floor, and the threshold for keeping a change must not be set inside it.